**Q: Repo is added through Claude's GitHub integration. Can I ask who changed a function last week, or have it summarize open PRs?**

Not through this integration. What Claude reads from the repository is limited to file names and file contents. Commit history, pull requests, issues, and repository metadata are all outside what it receives. A question about who last edited a function depends on commit history, and a summary of open PRs depends on pull requests, so adding the repository gives Claude nothing to base either answer on. Questions about the code itself are the right fit, for instance how the function works or where the retry logic is located in the files you added.